An administrator preparing computers for the Claude Enterprise HIPAA configuration may want Claude Code to turn away sessions that authenticate with `ANTHROPIC_API_KEY`, `ANTHROPIC_AUTH_TOKEN`, or `apiKeyHelper`. Either of two login keys in managed settings does that: `forceLoginOrgUUID` or `forceLoginMethod`. To also steer developers toward signing in through claude.ai rather than Claude Console, use the second key with the value `"claudeai"`, written as `"forceLoginMethod": "claudeai"`. These managed settings apply whether or not the HIPAA configuration is in effect for the organization.